While wiring up a school timetabling assistant on `claude-opus-5-6`, a developer writes a loop that flags every entry in the function list as "load later", the search entry included.

That breaks a rule of Claude Platform's tool search tool: at least one tool, normally the search tool itself, must stay non-deferred. Setup has three parts. The `tools` list includes a tool search tool, it provides every tool definition, and `defer_loading: true` goes on the tools that shouldn't load up front:

```json
[
  {"type": "tool_search_tool_regex_20251119", "name": "tool_search_tool_regex"},
  {
    "name": "find_free_room",
    "description": "Find an unoccupied classroom for a period",
    "input_schema": {
      "type": "object",
      "properties": {"period": {"type": "string"}},
      "required": ["period"]
    },
    "defer_loading": true
  }
]
```

The loop should skip the search entry, which never takes `defer_loading: true`. Claude 4.5 and later models support tool search.